# Briefing: when a Zoom RTMS client misbehaves

This briefing collects the troubleshooting guidance from the RTMS SDK quickstart in the partner-built Zoom plugin (`anthropics/knowledge-work-plugins`). It concerns `@zoom/rtms`, the SDK that receives RTMS media such as audio, video and transcripts from Zoom through a `client` object.

**The process crashes with a segmentation fault.** The quickstart's remedy is to upgrade the runtime to Node.js 20.3.0 or newer. It recommends Node.js 24 LTS.

**Audio metadata has no userId.** On a mixed stream, where audio is not split per participant, the quickstart says to identify the speaker with `onActiveSpeakerEvent`.

**Video settings have no effect.** Call order matters: `setVideoParams` has to run before `setAudioParams`.

**Joins fail or connections drop.** Two callbacks report these cases. In the quickstart's pattern, any `reason` other than 0 passed to `onJoinConfirm` counts as a failed join. `onLeave` removes the stream's client from the `clients` map and may optionally reconnect after an unexpected disconnect, which the example does after 2000 ms. The condition for that case is a placeholder comment that must be filled in:

```javascript
client.onJoinConfirm((reason) => {
  if (reason !== 0) {
    console.error(`Join failed with reason: ${reason}`);
  }
});

client.onLeave((reason) => {
  clients.delete(streamId);
  if (reason === /* unexpected disconnect */) {
    setTimeout(() => reconnect(), 2000);
  }
});
```

**More log detail is needed.** Three environment variables govern the SDK's logging. `ZM_RTMS_LOG_LEVEL` accepts error, warn, info, debug or trace. `ZM_RTMS_LOG_FORMAT` accepts progressive or json. `ZM_RTMS_LOG_ENABLED` is shown set to `true`.